**Calibration in the Eight-Category Launch Review Framework**

The Eight-Category Launch Review Framework in Anthropic's product-legal plugin calls its categories "stable framing concepts." The severity assigned inside a category is not fixed. Whether a finding is "Needs work" or a "Blocker" turns on the applicable jurisdictions, the sector regimes, and the company's own calibration, which is stored in:

```
~/.claude/plugins/config/claude-for-legal/product-legal/CLAUDE.md
```

The framework also instructs Claude to research the regulatory regimes that apply to the product's sector, audience and jurisdictions before concluding that a specific fact pattern is or isn't a problem.